Claire's draft review of an infrastructure engineer says "Great job" and little else. She has also been sitting on a concern for months without mentioning it, and she is unsure whether to include criticism at all.

The tips in the `performance-review` skill, part of Anthropic's human-resources plugin, speak to both problems. The first tip is to be specific. According to the skill, "Great job" isn't feedback, while a statement like "You reduced deploy time 40% by implementing the new CI pipeline" is. That example names both the result and the action that produced it, so Claire can rewrite her praise on the same pattern.

The second tip is to balance positive and constructive feedback. The skill says both are essential, so a review with only praise falls short. It also says neither should be a surprise, which Claire's unspoken concern would be if it first appeared in the written review.